# Decision guide: what you give up by blocking a host

Some connections from Claude Desktop on third-party (3P) can be blocked at the perimeter firewall while the app keeps running. Each has a different cost.

**DigiCert hosts on Windows devices.** Windows asks DigiCert whether the certificates that signed Claude Desktop have been revoked. Installing the `.msix` package is one trigger, and the app's Windows service also has Windows run the check, even when the app is closed.
- *Allow, where you can:* `ocsp.digicert.com`, `crl3.digicert.com`, and `crl4.digicert.com`, over HTTP on port 80.
- *Block:* the app installs and runs with no revocation check, and shell commands in tasks can be slower to start. Make the rule reject connections immediately. A rule that drops them with no answer can stretch an install to several minutes.

**Ubuntu update hosts.** The virtual machine that runs the shell commands of tasks uses these for its own security updates.
- *Block:* tasks continue to work. The operating system inside the virtual machine is then updated only when a Claude Desktop update ships a new version of the virtual machine.

**Plugin marketplace and plugin hosts.** Local Code sessions use these for automatic plugin updates.
- *Block:* sessions still start. A plugin that Claude Code can't fetch keeps its installed version.

**Hosts for Import from claude.ai.** The feature contacts them only while a user signs in to claude.ai and fetches an export in the import wizard.
- *Block:* users can still import an export file that was already downloaded, since that route needs none of the import hosts.